A new hire in a corporate legal department wonders why she has to register a lawsuit before getting any drafting help, since she already has all the documents in a folder.

In the litigation-legal plugin of Anthropic's claude-for-legal GitHub repository, matter intake, run with `/litigation-legal:matter-intake`, does three jobs. It runs the conflicts check. It sets up the matter's `matter.md` and `history.md` files. It writes the row in `_log.yaml`, the matter log, that the brief-section-drafter skill reads before drafting.

The brief-section-drafter skill tells Claude not to proceed on a matter that hasn't been through intake. It gives two consequences of skipping the step: the work is produced in an unmanaged location, and the firm's conflicts discipline is bypassed. Her folder of documents does not substitute for intake, because the skill looks for the `_log.yaml` row.